Managing Zoom resources from a server means performing API operations on four kinds of things that the Zoom plugin's Query Routing Playbook lists by name: meetings, users, recordings and reports. The playbook, part of the partner-built Zoom plugin in Anthropic's knowledge-work-plugins repository, treats a query about such operations as a routing signal and explains the route as "Server-side Zoom resource management". Claude is directed to pass these requests from the `zoom-general` routing layer to the `zoom-rest-api` skill.